**Decision guide: resolving `user_profile_already_linked`**

In Claude Platform OAuth linked billing (beta), a connection ties a customer's Claude organization to one of your app's user profiles. When linking fails with `user_profile_already_linked`, start from the first words of `error_description`.

**Does it begin `This organization already has an active connection`?** Another of your profiles already holds this organization's connection. The error doesn't say which profile, so open the User profiles page at platform.claude.com/customers/user-profiles and look for a profile of this customer marked **Linked**.

- *You find one.* Anthropic doesn't show the organization behind a linked profile, so have the customer confirm that it is theirs. Then choose: bill the customer through that profile, or unlink it and send them to approve again with the profile that was refused.
- *No profile of this customer is linked.* The person might have picked an organization belonging to another of your customers. Send them through approval again and ask them to check their selection.

**Does it begin `This user profile already has an active connection`?** The profile you sent is tied to some other organization. One possible explanation is that the person is signed in to an account that can't approve for the linked organization. Hold off on unlinking, because unlinking stops billing this profile's customer. Ask first whether the customer wants to move to another organization.

- *They want to stay.* Leave the connection in place. If an approval is still needed, get someone with the Admin or Billing role in the linked organization to approve with the same profile.
- *They want to move.* Follow the procedure for moving a customer to another organization.